The Built with Opus hackathon was a global event, and most of its leading finishers came from outside professional software development. Of the top five winners, four weren't professional developers. That figure is given in the description of Jun Tsuji's Code with Claude session on the democratization of software development, which names the hackathon as one of the things the session draws on.